Talking a problem through, polishing a draft, generating ideas, asking a question or testing a thought against Claude as a sounding board are all jobs for Chat, the turn-by-turn conversation mode of the Claude desktop app. The mode for delegating whole pieces of work sits beside Chat rather than taking over from it, so none of those uses move to Claude Cowork.